`Read()` deny rules in Claude Code were applied to Bash arguments by a change in version 2.1.259, and version 2.1.260 reverted that change. The changelog names two problems. Under a `Read(./**/build/**)` rule, the change denied `npm run build` in every mode. It also made `cd … && grep` prompt even in auto mode.